**Q: New to Zoom's REST API here. How do I make a new doc programmatically, and how do I get rid of one afterwards?**

Both actions belong to the File Management group of the Zoom Docs API, as listed in the Zoom plugin's endpoint reference in Anthropic's knowledge-work-plugins repository. Creating a file is a POST to `/docs/files`, and that operation has the ID `CreateDoc`. Deleting uses the DELETE method on the path of one specific file, where `{fileId}` is a placeholder for that file's ID, and its operation ID is `DeleteFile`.

```
POST   /docs/files            CreateDoc
DELETE /docs/files/{fileId}   DeleteFile
```

Both paths are appended to the base URL `https://api.zoom.us/v2`. Check each operation's Zoom API Hub page for its exact scopes before implementing.